**Keeping preferred editors at Money Forward**

Engineers at Money Forward work in a varied set of development environments, including WebStorm, JetBrains IDEs, RubyMine and VS Code, and they did not have to give up those tools to get AI assistance. A design built on a command-line interface made this possible, and Anthropic's case study describes it as essential for the company. The tool with that CLI-based architecture, applied to full features, large-scale refactoring, PR review automation and automated onboarding, is Claude Code.